A mobile banking app's engineering team wants per-developer figures for Claude Code. The person building the report keyed it on API keys, and several engineers who use Claude Code daily are missing from it.

Keys are an unreliable join here, because sign-in methods differ. In the Usage and Cost Analytics API, which is in beta, `api_key_id` depends on how a member signed in to Claude Code with their Claude Console account. When Claude Code creates an API key at sign-in, `api_key_id` holds that key's ID, and the key lives in the Claude Code workspace. Following a sign-in without an API key, `api_key_id` is `null`.

The `actor` dimension, which names who a request is attributed to, is that member under either method. Requesting `group_by[]=actor` on `GET /v1/organizations/analytics/usage` therefore captures both sets of engineers.